# Troubleshooting `ant` CLI setup for Claude Managed Agents

These entries cover problems with Anthropic's `ant` CLI while preparing to use Claude Managed Agents (beta) on the Claude API.

**The shell cannot find `ant` after installing with Go.** The command `go install github.com/anthropics/anthropic-cli/v2/cmd/ant@latest` writes the binary to `$(go env GOPATH)/bin`. When that directory is absent from `PATH`, add it:

```bash
export PATH="$PATH:$(go env GOPATH)/bin"
```

Check the toolchain too, because this install method requires Go 1.26.11 or later.

**You signed in inside WSL, but code started outside WSL does not find the sign-in.** On Windows, the CLI can be installed within Windows Subsystem for Linux (WSL) using the curl command. A sign-in made with the CLI in WSL is found by code that also runs in WSL, so launch your program there.

**You ran `ant auth login`, but your signed-in credentials are not being used.** Look for the `ANTHROPIC_API_KEY` environment variable. After a login, the Anthropic SDK and the CLI use your credentials automatically unless that variable is set.

**An API key worked earlier but a new terminal does not have it.** Running `export ANTHROPIC_API_KEY="sk-ant-..."` sets the key for the current shell session only. Export it again in the new shell, and the SDK and the CLI will read it without extra configuration.

**The browser skipped the organization prompt at first sign-in.** That choice appears if you belong to more than one organization. The first sign-in through `ant auth login` then asks you to select a workspace.